The Claude Enterprise Administrator Guide is a deployment, configuration and adoption playbook that splits a Claude Enterprise rollout into four phases. Phase 1 is Technical Setup, Phase 2 is Change Management & Launch, Phase 3 is Enablement & Training, and Phase 4 is Scaling Adoption. The steps in Technical Setup should be finished before Claude is launched to the organization. Alongside the phases, the guide covers access controls for Claude.ai and Claude Code, configuration options, and seat management.